**What the `auto` evaluation trusts in Claude Managed Agents**

The `auto` permission policy in Claude Managed Agents has the server evaluate each tool call, and that evaluation treats session content as material to assess, not as instructions to follow. Two kinds of text count as the developer's intent: what you post in `user.message` events, and the description of a `user.define_outcome` event. Such text can lead the server to allow a call it would otherwise deny. Some calls are evaluated as high-risk regardless of what it says.